**Our agent shortens old messages as it goes and never hit an error on Claude Fable 5.1. Will it survive on Claude Fable 5.2?**

Not as it stands. Claude Fable 5.2 and Claude Mythos 5.2 enforce the preserved-thinking prefix check, the test that the conversation before a replayed `thinking` block is unchanged, for every account. An edited history gets a 400 unless the request sets `prefix_mismatch_behavior` to `"drop_block"`, which drops the failing blocks instead.

A clean run on Claude Fable 5.1 proves little, since a 400 there is possible but not certain. The record-only mode, where leaving the field unset yields a `thinking_mismatch_allowed` entry, doesn't exist on either 5.2 model. Either set `"drop_block"` or stop editing earlier content.